**Worked example: a mixed fleet of devices and Claude for Intune**

Consider a company that manages its iPhones and iPads with Microsoft Intune. Some staff carry company-issued iPads, and others work from iPhones they own. An IT administrator wants both groups to have a managed Claude app.

Claude for Intune fits this case. Anthropic announced its availability in the Claude changelog on October 5, 2026, describing it as a way for organizations that use Intune for iPhones and iPads to give employees a managed Claude app on company devices and personal ones alike. The company in this example is on an Enterprise plan with SSO (single sign-on) set up for Claude, which is the condition for availability.

The administrator's first move is a request. She contacts the company's account team and asks for Microsoft sign-in to be enabled for the company's email domains. Claude support could have taken the same request.

Her IT team then works through setup. For protection, the team can use Microsoft Entra Conditional Access and Intune app-protection policies, and these are available to it whether a given device is the company's property or an employee's.

When setup is finished, the employees take over. One colleague with a company iPad gets the app from the Company Portal. Another, using a personal iPhone, downloads it from the App Store. Both look for the listing "Claude Intune", and both then sign in with Microsoft and the company's SSO.